`default_role` is the role that a self-hosted Claude Managed Agents server gives a single sign-on caller whose groups match no entry in `roles`, the list of group-to-role pairs. Both fields belong to an `auth.issuers` entry, which should set `roles`, `default_role`, or both. The field has no default. Set it only if everyone who can get a token for this audience should have access.

```yaml
roles:
  - group: platform-admins
    role: admin
default_role: user
```